**Flash cards: finishing a tool conversation in PHP, Java, Ruby and Rust**

These cards cover the tool runner, the beta helper in Anthropic's SDKs that runs the tools Claude calls and sends the results back.

**Card 1.** *A PHP runner was created with `$client->beta->messages->toolRunner(...)`. Which call produces Claude's last message, and how is the answer printed?*

Call `runUntilDone()`, then echo the blocks whose type is `'text'`.

```php
$finalMessage = $runner->runUntilDone();
foreach ($finalMessage->content as $block) {
    if ($block->type === 'text') {
        echo $block->text, "\n";
    }
}
```

**Card 2.** *What is the matching one-line call on Java's `BetaToolRunner`?*

None exists, since the Java SDK has no `until_done()` shortcut. Loop until the runner is exhausted and replace a variable on each pass.

```java
BetaMessage finalMessage = null;
for (BetaMessage message : runner) {
    finalMessage = message;
}
for (BetaContentBlock block : finalMessage.content()) {
    block.text().ifPresent(textBlock -> IO.println(textBlock.text()));
}
```

**Card 3.** *Does Ruby's `runner.run_until_finished` return the same kind of value as PHP's `runUntilDone()`?*

No. The Ruby method returns all messages from the run, and the PHP method returns the final one.

**Card 4.** *Besides PHP's method, which named calls return just the final message?*

Python's `until_done()`, C#'s `RunUntilDoneAsync()` and Go's `RunToCompletion(ctx)` do.

**Card 5.** *How does a Rust program create a tool runner?*

It can't, because the Rust SDK doesn't include one. A Rust application uses the manual loop, in which its own code handles tool calls, tool results and the conversation.